`GET /v1/environments/{environment_id}/work/stats` reports the state of the work queue for one self-hosted environment in Claude Managed Agents (beta). The Python, TypeScript and Ruby SDKs expose it as `client.beta.environments.work.stats()`. Go and C# use the capitalized form `client.Beta.Environments.Work.Stats()`. From a terminal, the `ant` CLI offers the same request:

```bash
ant beta:environments:work stats
```